A Java developer who wants the Claude API to run application code automatically needs two things: a class holding the tool's parameters and a function doing the work. The Java SDK's tool runner, a beta helper that executes tools whenever Claude requests them, parses each call's input into that class and hands the object to the function, which reads public fields such as `input.location` and `input.unit`. The two pieces are joined by `BetaRunnableTool.of(InputClass.class, input -> ...)`, imported from `com.anthropic.helpers.BetaRunnableTool`.

```java
import com.anthropic.helpers.BetaRunnableTool;

static class GetWeather {
    public String location;
    public String unit;
}

BetaRunnableTool tool = BetaRunnableTool.of(
    GetWeather.class,
    input -> BetaToolResultBlockParam.Content.ofString(
        input.location + " in " + input.unit));
```